Raising `limits.mcp_call_timeout` gives slow MCP tools more time on a self-hosted Claude Managed Agents server. The value is the longest that one MCP tool call can run before the server gives it up, and it is `4m` unless changed. The matching environment variable is `CMA_LIMITS__MCP_CALL_TIMEOUT`. On Docker Compose, edit the key in `compose.config.yaml`, run `docker compose restart cma-server`, and check that `docker compose ps cma-server` shows `healthy`, because the restart succeeds even if the server can't start.